Per-member usage figures in Claude for Government come from calling the Analytics API with an organization's key. A tenant usage key (beta), which covers multiple organizations, can't supply them, and a request that includes a member parameter is answered with a 400 error. The three parameters that trigger this error with a tenant usage key are `actor_ids[]`, `exclude_deleted_users`, and `group_by[]=actor`.